**Q: There's a little underlined badge at the bottom of my Claude Code prompt that seems tied to my git branch. What is it, and which setting controls it?**

That badge represents the open pull request or merge request for your current branch. Claude Code displays it in the prompt footer, and the colored underline indicates the request's status.

The controlling key is `prStatusFooterEnabled`, a Boolean that defaults to `true`, so you didn't have to enable anything. In `/config` it is labeled **Show PR status footer**. It is a global config setting, which means it lives in `~/.claude.json`, and Claude Code ignores it in `settings.json`. With `true`, the footer shows the badge when the conditions for PR review status are met. With `false`, Claude Code skips the footer's check and doesn't show the badge.